**Counting denied tool calls in a multiagent session from Java**

*Using the Java SDK with Claude Managed Agents, I want a tally of tool calls that the server refused or put on hold. My session has several agents. Where's the data?*

Read `evaluatedPermission`. The field is named `evaluated_permission` in general, `evaluatedPermission` in Java and PHP, and `EvaluatedPermission` in C# and Go. It shows tool calls the server denied or paused, and in Claude Managed Agents (beta) it appears on three event types:

- `agent.tool_use`
- `agent.mcp_tool_use`
- `agent.custom_tool_use`

Cover all three in your tally. Since yours is a multiagent session, listing the session's events is only part of the job: list each thread's events as well.